**In the Claude Console I typed `hello-mcp` as the Subdomain, since that's the container's name. Right value?**

Use `echo`. For MCP tunnels on Claude Platform (research preview), the **Subdomain** field corresponds to a route name in the proxy config, the key on the left, while the container address is the value on the right. The quickstart's `config/mcp-proxy.yaml` contains:

```yaml
routes:
  echo: http://hello-mcp:9000
```

So when you add the tunnel under **MCP servers** for an agent, set **Subdomain** to `echo` and **Path** to `mcp`. Together with your tunnel's domain, those produce `https://echo.<your-tunnel-domain>/mcp`, the address at which Claude reaches the sample server.